Two tenant administrators from neighboring counties compare screens on a call and notice that their Claude for Government portals look different. Raj sees one long list of checks. Beth sees the tenant's checks plus a card of organization names. Raj worries that something failed to load.

Both views of the Readiness page (**Settings > Readiness** in the tenant admin portal) are correct, because the layout depends on the number of active organizations. Raj's tenant has a single active organization, so the checks from that organization's Readiness page appear in the same list as the tenant-level checks. Beth's tenant has more than one active organization, so a card lists each one as **Ready** or with the step that blocks it. She can scan the card to see which organizations need attention.